**Questions sellers ask about Salesforce in Claude**

These answers are for members of an organization whose admins have already set up Salesforce in Claude. The plugin is built by Salesforce and is in beta on all paid Claude plans for organizations that Salesforce approves through its sign-up.

**What happens when I open it for the first time?**
A setup skill runs. It learns your role and your book of business, then personalizes the plugin's skills to you.

**What work can the skills help with?**
Salesforce built 37 sales skills for the plugin. Following up after a meeting, preparing for a renewal, checking pipeline coverage and building a QBR (quarterly business review) deck are examples of the workflows that they address.

**Can Claude see records that I can't?**
No. Claude is signed in as your own Salesforce account, and the Salesforce permissions that you already have set the boundary of what it sees. A colleague with different permissions gets a view that matches theirs.

**Will Claude edit Salesforce without telling me?**
The default behavior is to ask first. Each change that Claude proposes goes to you for approval before it is written. If a meeting follow-up leads Claude to suggest two updates, you are asked to approve each of them.

**Where do I use the plugin?**
It currently works in chat and in Claude Cowork (web and desktop).